`inference_data_privacy` is an optional object in the `BetaWorkspace` response of the Claude API's beta Create Workspace endpoint. It describes where the Workspace's retained inference data and transcript copies go, and whether Anthropic's human review applies. The API returns it only if the request sends `efs-2026-10-01` in the `anthropic-beta` header. Its `safeguards_storage` field is included even if the organization doesn't have External Storage enabled. The other two fields, `human_review` and `transcripts_storage`, each appear only if the corresponding feature is enabled.

```
anthropic-beta: efs-2026-10-01
```